A data analyst at a regional newspaper has just had a colleague set up an agent deployment on the Claude API. She doesn't want to wait to see whether it works. She would like to kick it off this minute and look at the result before she goes home.

The beta Deployments API has an endpoint for exactly this, named "Run Deployment Now". It is a `POST` request to the deployment's path followed by `/run`:

```
POST /v1/deployments/{deployment_id}/run
```

She substitutes the ID of her deployment for `{deployment_id}` and sends the request. The `/run` suffix matters. A `POST` to `/v1/deployments/{deployment_id}` without it is the Update Deployment endpoint, which is a different operation.